Four tool names ending in `-detail` cover balances, positions, standing authorizations and transactions: `schwab-as-get-balances-detail`, `schwab-as-get-positions-detail`, `schwab-as-get-standing-authorization-detail` and `schwab-as-get-transaction-detail`. Five more names refer to account holders, move-money activities, object status events, statuses and tax withholding elections: `schwab-as-get-account-holders`, `schwab-as-get-move-money-activities`, `schwab-as-get-object-status-events`, `schwab-as-get-statuses` and `schwab-as-get-tax-withholding-elections`. Together these nine are the get tools of the Schwab Advisor Services connector, which gives Claude read-only access to Schwab Advisor Center information.